Finance teams using Brex do not need to translate their policies into technical rules or decision trees, according to Anthropic's case study on the company. Instead of setting up complex rule configurations, they can upload policy documents directly into the system for the AI to interpret. The study lists this Claude-powered capability as AI-powered policy interpretation.